**The Microsoft 365 connector for Claude: what it is and who sets it up**

The Microsoft 365 connector links a person's Microsoft 365 account to their own Claude account, so that they can search SharePoint, OneDrive, Outlook, and Teams from Claude. Every Claude plan includes it: Free, Pro, Max, Ultra, Team, and Enterprise.

Whether an administrator is involved depends on the kind of Microsoft account. Work and school accounts require a Microsoft Entra tenant, and they are the accounts that admin setup applies to. Personal Microsoft accounts need no admin setup, and they aren't shown on Team and Enterprise plans.

For work and school accounts, setup has two parts that come before anyone can connect:

1. On Team and Enterprise plans, a Claude organization owner enables the connector for the organization.
2. In every tenant, whatever the Claude plan, a Microsoft Entra Global Administrator grants a one-time consent that authorizes the integration.

A Pro subscriber with a work account therefore skips the first part but still depends on the second.

A third part, enabling write tools, is optional. Write tools let Claude act on a member's behalf. With them Claude can send email, manage drafts and calendar events, update mailbox settings, create and update files in OneDrive and SharePoint, and send messages in Microsoft Teams. An organization that only wants search can leave them off, because the read and search tools behave the same with write tools enabled or not.